Example-based prompting, where a prompt contains a sample of the desired output, is more effective than abstract instructions for getting consistent output from Claude. An abstract instruction describes the format in general terms, while an example displays it. For a competitor report, that means including an actual `<competitor>` block with its nested tags in the prompt, not merely explaining in prose which parts the report ought to contain.